**The strawberry puzzle**

Dmitri sets crosswords for a local paper and recently started using Claude. He remembers a time when most large language models (LLMs) couldn't say how many r's are in "strawberry", and he wonders how software that writes whole paragraphs could have stumbled on something a child can count.

Tokenization explains it. Before a language model processes text, the text is split into tokens: chunks of text, each with a numerical ID from a vocabulary the model learned. The model is handed one ID per chunk, not a row of individual letters. Dmitri sees s-t-r-a-w-b-e-r-r-y on the page, while the model receives IDs standing for chunks of it.

That one mechanism accounts for a surprising amount of what language models find easy and hard. It is also how Claude usage is calculated, since tokens are the unit for rate limits and API bills.